**Design note: candidate workloads for Programmatic Tool Calling**

**Background.** Programmatic Tool Calling (PTC) lets Claude, through the Claude API, write code that both orchestrates tool calls and works on their results within the code execution environment. It stands out in two situations: big datasets rich in metadata, where it dramatically lowers context consumption, and workflows with sequential dependencies, which it streamlines.

**Workloads to consider.** Five kinds of work are suggested for the pattern:

| Workload | Distinguishing trait |
|---|---|
| Financial data analysis and reporting | Lookups happen in sequence |
| Health checks across multiple entities | They depend on the results of an initial scan |
| Processing of large files | Metadata is present, and CSV, JSON or XML must be parsed |
| Aggregation of database query results | Follow-up queries are needed |
| Batch API operations | Conditional logic is driven by initial results |

**Shared structure.** Most of these involve several tool calls in a row, or a loop over entities of the same kind, much as an expense agent checks spending and budget for each team member in turn. They also leave room for computational logic to cut down the material that flows through the model's context. Either trait is a reason to favor PTC.

**Constraint.** The tools exposed to Claude's code have to be safe for programmatic and repeated execution without human oversight. Each tool in a candidate workload should be reviewed against this condition, because a loop written by Claude may call it many times with no person in between. A batch API operation can match the structural traits above and still fail this test.